An on-call engineer at a recruiting startup sees the weekly cleanup script fail. The script removes old bulk jobs from the Claude API, and its log shows only "400", which is not enough to tell one failure from another.

The script uses Delete a Message Batch, `DELETE /v1/messages/batches/{message_batch_id}`. Besides the general HTTP errors that any Claude API method can return, this endpoint has two specific error codes, and both come with HTTP status 400:

- `claude_code_key_creator_not_member`
- `organization_on_hold`

Since the status is the same for both, the engineer has to read the response body. The code is the value of `error.details.error_code`. She changes the script to log that field next to the status, so the next failure shows whether one of these two codes was returned.